Logging only the failed firings of a scheduled agent can be done with a plain request, `GET /v1/deployment_runs?deployment_id=...&has_error=true`, in the Claude Managed Agents beta (header `managed-agents-2026-04-01`). Each result is a deployment run whose session could not be created. TypeScript code gets the same list from a `for await` loop over `client.beta.deploymentRuns.list`:

```typescript
for await (const run of client.beta.deploymentRuns.list({
  deployment_id: deployment.id,
  has_error: true,
})) {
  console.log(run.created_at, run.error?.type, run.error?.message);
}
```